Trusting the person who wrote a local server does not settle whether it is safe to run. Installing a Model Context Protocol (MCP) server on your machine also fetches all of the packages it depends on, and a supply chain attack may have compromised any one of them. Among the threats to local MCP servers, this case of an honest author with a tainted package is known as a compromised dependency.